Two risks come with fetching support tickets on a schedule for Claude to classify. Checking very often might send calls to the ticket system that serve no purpose, and checking rarely might make the whole process too slow. What a team gains by accepting these risks is a simpler build than an integration driven by webhook events (the push-based design). The approach with this profile, easier implementation but sensitivity to how frequently it runs, is pull-based integration.